The prompts behind a theater stage-management assistant were tuned for `claude-opus-4-7`, and nobody wants to change models mid-season. Rehearsal threads have grown very long, though, and the developer wonders if automatic summarizing requires an upgrade first.

It doesn't. Threshold compaction, the beta Messages API feature that summarizes older context when input tokens reach a threshold (150,000 by default), supports five Claude 4-series models: `claude-opus-4-8`, `claude-opus-4-7`, `claude-opus-4-6`, `claude-sonnet-4-6` and `claude-haiku-4-5-20251001`. The assistant keeps its model ID, sends the beta header `compact-2026-01-12`, and adds `{"type": "compact_20260112"}` to `context_management.edits`. The request's `max_tokens` deserves a check at the same time, since it also caps the summary, and too low a value can truncate or lose the summary without any error.